A developer at an energy nonprofit wants a button on the outreach site that produces a slide deck. His prototype gets an outline from Claude and then copies it into slides with brittle home-made code.

Anthropic's pre-built PowerPoint Agent Skill creates presentations during code execution. A Skill is a folder of instructions, scripts, and resources, and this one has the ID `pptx`. With the Python SDK and `claude-opus-5-6`, the Messages API request is:

```python
client = anthropic.Anthropic()

response = client.messages.create(
    model="claude-opus-5-6",
    max_tokens=4096,
    container={
        "skills": [{"type": "anthropic", "skill_id": "pptx", "version": "latest"}]
    },
    messages=[
        {"role": "user", "content": "Create a presentation about renewable energy"}
    ],
    tools=[{"type": "code_execution_20250825", "name": "code_execution"}],
)
```

`container` selects the Skill, and `tools` supplies the code execution tool that Skills require. The response carries a `file_id` for each created file, which he downloads with the Files API.